**Self-hosted runner log lines for alerts**

`account workload drained`, `RefreshToken call:` and `IssueSessionToken call:` are the strings that alerts should look for in Claude Code self-hosted runner logs. Claude Code 2.1.345 (December 10, 2026) changed log lines that alerts may match. The first string is the one to look for when a runner exits.

```
account workload drained
RefreshToken call:
IssueSessionToken call:
```